Customers of a sneaker-resale app rarely remember their order numbers, so a developer plans to stop asking and have the assistant fetch the purchase list itself. She has penciled in one fewer exchange per chat as a saving.

That saving needs measuring on the Claude API before it goes in the budget. Anthropic's first search with the Claude API skill's `hillclimb` command tried this edit on tau2-bench retail on September 6, 2026, using Claude Sonnet 5 at `low` effort: look up the customer's orders after login instead of asking for an order ID. It proved cost-neutral, because the freed turn became another lookup turn.

The apparent accuracy gain didn't hold either. The edit scored 79.8% on the two runs that selected it, then 74.3% on three fresh runs of the 57 held-out tasks. She should count total turns, lookups included, and retest on fresh runs.